Before any code exists, the architect of a travel-itinerary planner on Cloud Run wants to sketch how Anthropic will recognize her service. She needs to see what Google's signed token actually contains.

In Workload Identity Federation, that token is exchanged for a short-lived Claude API access token. Decoded, a sample payload reads:

```json
{
  "iss": "https://accounts.google.com",
  "aud": "https://api.anthropic.com",
  "sub": "104892...",
  "azp": "104892...",
  "email": "inference-worker@my-project.iam.gserviceaccount.com",
  "email_verified": true,
  "exp": 1775527120
}
```

`iss` holds the Google issuer that gets registered with Anthropic, and `aud` shows the audience that the workload requested. `sub` is the Google service account's opaque numeric unique ID, shortened in this sample, and `email` is the account's readable address. The `email` claim appears when the metadata request includes `format=full`. Her federation rule should match on both `sub` and `email`.